Suppose a client sends a message to a Claude Managed Agents (beta) session, a model request begins, and only afterward does the client connect to the stream with previews requested. It sees no incremental text for the reply being generated. That text reaches it as the buffered `agent.message`, emitted when the model request completes. The cause is a limitation of event deltas: an event already in flight when the connection opens produces no `event_delta` events on that connection, and missed deltas cannot be re-requested.